**Q: I have a 25 MiB file I'd like Claude Code to upload as an asset with the Artifact tool. I remember a 20 MiB ceiling. Do I need to shrink it?**

No, provided you are on Claude Code 2.1.333 or later. The 20 MiB figure was the earlier limit. Version 2.1.333, released November 30, 2026, improved Artifact tool asset uploads to accept files of up to 32 MiB, so a 25 MiB file fits. A file larger than 32 MiB is over the limit that release set and would need to be reduced.

Check which version you have before uploading:

```
claude --version
```